**Q: What's in the sample inclusion list in the clinical-trial-protocol skill's template, and can I edit it?**

Section 5.1 of the NIH/FDA protocol template in the clinical-trial-protocol skill, in Anthropic's anthropics/healthcare repository, gives a nine-item example list that you customize as needed. Its items include a signed and dated informed consent form, stated willingness to comply with all study procedures and availability for the study's duration, ability to take oral medication and willingness to adhere to the regimen, and agreement to follow the Lifestyle Considerations in section 5.3 throughout the study. Angle-bracket placeholders mark details you supply, such as age range, condition and laboratory ranges:

```
3.  Male or female, aged <specify range>
5.  <Specify laboratory test> results between <specify range>
```